The **Turn on for all agents** button does more than save a setting. In self-hosted Claude Managed Agents, it finishes enabling risk detection, the feature that reviews agent sessions for risks, and it launches the first check at once. That check sends the content of recent sessions to your inference provider, and the calls are billed to you. Uncheck every agent that you want left out before you press it.